A newly hired litigation paralegal at a firm wants an AI setup that speaks about briefs and discovery, and she worries it will assume she runs a company's whole docket. The litigation-legal plugin, from the GitHub repository anthropics/claude-for-legal, handles this in its setup skill, `/cold-start-interview`. Early on, it asks a branching question: "How do you work litigation?"

Four answers are offered: (a) in-house managing a portfolio, (b) at a firm as the associate or paralegal who produces the work product, (c) solo or small firm running a caseload, or (d) something else, described in a sentence. She picks (b). That choice decides which parts of the interview run, so she gets case theory and seed briefs instead of reserves and board memos. It also sets defaults for `/matter-intake`, `/portfolio-status` and `/oc-status`, and the vocabulary of every other skill in the plugin.